A recruiter wants offer letters prepared automatically but held unsent until she has read them. Her developer needs calls to save, revise, discard and finally send such an email.

The Zoom Mail API's Drafts tag has six operations for this, as listed in `references/mail.md` of the partner-built Zoom plugin for Claude (`rest-api` skill, repository `anthropics/knowledge-work-plugins`):

```
GET    /emails/mailboxes/{email}/drafts            list_draft_emails
POST   /emails/mailboxes/{email}/drafts            create_draft_email
POST   /emails/mailboxes/{email}/drafts/send       send_draft_email
GET    /emails/mailboxes/{email}/drafts/{draftId}  get_draft_email
PUT    /emails/mailboxes/{email}/drafts/{draftId}  update_draft_email
DELETE /emails/mailboxes/{email}/drafts/{draftId}  delete_draft_email
```

The developer creates the letter with a POST to `/drafts`, fetches it with GET, and applies changes with PUT on `/drafts/{draftId}`. A rejected letter is removed with DELETE. Sending uses POST `/emails/mailboxes/{email}/drafts/send`, a path that has no `{draftId}` segment.